**We run sales, books and support on Zoho and track tasks in monday.com. What do those connectors do in Claude for Small Business?**

Going by the partners' own statements, the Zoho integrations answer questions across apps and the monday.com connector turns items into tracked tasks. With Zoho CRM, Zoho Books, and Zoho Desk connected, an owner can ask one question and get an answer that draws on all three: which deals are stalling, which invoices are overdue, and which tickets need a reply today. The monday.com connector takes items such as post-meeting action items, leads to call, or what the month-end close turned up, places each on your board with its context, assigns the right owner, and keeps track of progress.